Where should a recorder sit? A brewery's batch-planning assistant on Claude Haiku 5.5 keeps losing earlier reasoning, and its calls travel from the app through a company gateway to the Claude API.

Preserved thinking on Claude Haiku 5.5 checks each replayed `thinking` block against the `system` prompt, `tools` and earlier messages as the API received them. The useful recording is the one nearest the wire. Where possible, capture at the HTTP layer, using an SDK hook, a logging transport or a proxy.

With a gateway, proxy or model router in the path, move the recording point to where requests leave that layer. A router can rewrite the system prompt, the tools or the history after the application has built the request, and a recording taken upstream never shows that edit. The brewery team should log bodies on the gateway's outbound side.